**Tool permission restrictions for the Microsoft 365 connector**

**Tool permission restrictions** (it may be labeled **Tool permissions**) is where Team and Enterprise organizations limit each tool in Claude's Microsoft 365 connector for everyone. Go to **Organization settings > Connectors**, open the **Microsoft 365** row's menu, select **See details**, and open **Tools** or **Configuration** if tabs are shown. Each tool's row has buttons for **Always allow**, **Always ask**, and **Blocked**; hovering over a button reveals its name. If no tools are listed, connect your own Microsoft account first.